**Shared type is changing, and call sites in several packages need updating. How should I run this in Claude Code?**

Changing a shared type together with every place that uses it is a typical cross-package change in a monorepo, and two techniques help keep it consistent. First, give Claude the whole job in one Claude Code session, meaning the type edit plus all of its call sites, so the same decisions apply to each edit. Second, plan before editing. In plan mode Claude writes its plan to a file, and Claude Code re-injects that file each time a long session compacts its context, so the plan persists even where conversation history may not.